An engineer's agent mixes screen clicks with shell commands, and he needs to know whether replies to both kinds of call are labelled the same way. With the `computer_toolset_20260801` toolset on the Claude API, they differ. Each member's `tool_result` must carry the same `toolset_name` as the `tool_use` it answers, which for these calls is `toolset_name: "computer"`. Results for ordinary tools, such as an explicitly defined `bash`, must not carry that field.

The computer-use-best-practices demo in anthropics/claude-quickstarts applies the rule in `_tool_result_block`, which stamps the name onto member results. It also covers a case that is easy to overlook. When a user presses Ctrl-C to interrupt a turn, the demo fills in `[interrupted by user]` results, and `_tool_result_block` stamps those too. His own loop needs the same label on any placeholder result for a member call.